**Questions and answers: what Garvan Institute scientists expect from AI**

These answers summarize what two professors at the Garvan Institute of Medical Research, Chief Scientific Officer Sarah Kummerfeld and Daniel MacArthur, told Anthropic in a customer Q&A about the institute's use of Claude.

**Where does AI help in developing a new drug?**
Kummerfeld began with the odds: of all the drugs in research and development, only a tiny percentage clear every stage and get to market. AI, in her view, improves the screening of hypotheses, which keeps lab time away from dead ends. It also brings together many data sets in ways that weren't possible before.

**Does lab work still depend on trial and error?**
Less than it did, according to Kummerfeld. She said the concept of rational drug design "is actually becoming a reality." A large language model can help identify a target, after which protein structure prediction tools let researchers design new antibodies. Where a lot of trial and error was once needed, researchers can now come in with a very specific hypothesis.

**Will research teams get smaller?**
Kummerfeld did not see Garvan's workforce shrinking. What she expected to change was the nature of the work. Agents can handle menial tasks, and the roles that covered those tasks would move toward much more high-level thinking.

**Is it easy for an institute to get there?**
MacArthur said it is not. Empowering teams to use agentic tools may require substantial changes to things like IT governance.

**What did he expect the effort to produce?**
Looking ahead from the interview, MacArthur predicted "a massive difference over the next couple of years" in the output from research organizations that manage it successfully.